**I administer IAM for our Google Cloud projects, and a developer just asked for `roles/claude.user`. I thought Agent Platform roles handled all Claude access. What is this role, and is there anything on audit logging?**

Agent Platform IAM roles cover only the Google managed offering. The role in that request belongs to Claude Models on Google Cloud (Anthropic managed), where Anthropic operates the Claude API. You grant access to each offering separately, and the Anthropic managed one uses these roles:

```
roles/claude.admin
roles/claude.user
roles/claude.viewer
```

Audit logging is documented too. The offering has IAM permissions, IAM roles and audit log types, and one reference covers all three: "IAM permissions for Claude Models on Google Cloud (Anthropic managed)", at https://platform.claude.com/docs/en/api/claude-models-on-google-cloud-anthropic-managed-iam-permissions.